One extra image needs a tag matching the rest of the release when certain Kubernetes deployments of self-hosted Claude Managed Agents are upgraded. It is the egress gateway's image, and the requirement applies only if your deployment runs that gateway. Build it, tag it identically to the other images of the release you are moving to, and push it. The step recurs with each upgrade.